Two wishes collide at a boat-rental marketplace: the maintenance agent should remember each vessel's quirks across sessions, and its scripts should run on the marketplace's own machines. The company hasn't yet chosen between Claude Platform on AWS and Claude Models on Google Cloud (Anthropic managed).

In Claude Managed Agents (beta), the first wish maps to a memory store (a `memory_store` resource attached to the session) and the second to a `self_hosted` environment. On these two platforms they can't be combined. Claude Platform on AWS rejects the memory store at session create when the environment is self-hosted, and Claude Models on Google Cloud (Anthropic managed) doesn't support memory stores on self-hosted sessions. If remembering matters more, the maintenance sessions can use a `cloud` environment, where Anthropic runs the container and attaches memory stores as usual on either platform.